A completion badge is available to people who study evals on Claude Academy, an eval being a test on one's own cases that yields a number for making a decision. The way to get the badge is to pass a graded quiz. Both the quiz and the badge are part of "Introduction to Evals," the course for people with a working prompt and no graded eval.